Suppose an MCP server runs on a developer's machine with no public port open, and Claude still needs to call it. Claude Platform covers this case with a feature named MCP tunnels. Because it is in research preview, the first step is an access request at https://claude.com/form/mcp-tunnels. Organizations on Claude Enterprise should read the separate guide, MCP tunnels in Claude Enterprise, since the Claude Platform pages and the Enterprise pages are documented independently.